Some code can be reached in a default install even though no default functionality uses it. Locating that code, tracing the path that proves it is reachable, gating it while default behavior stays unchanged, testing the gates with a regression suite and measuring how much was reduced make up one job in Anthropic's Claude Security plugin for Claude Code. That job is the first stage of the attack-surface-analysis skill's pipeline, called Default Attack Surface Reduction. It is defined in the file default-attack-surface-reduction.md in the GitHub repository anthropics/claude-plugins-official.